**The `renew-cert` command for MCP tunnels on Docker Compose**

`renew-cert` renews the server certificate that the setup component issues for a Claude Enterprise MCP tunnel. On Docker Compose, run it from the deployment directory on the first host:

```bash
docker compose run --rm -T setup renew-cert --output=dir:/data --renew-before=720h
```

A successful renewal logs `certificate renewal completed successfully`. When more than 30 days remain, the log instead shows `not yet due for renewal; skipping`. A manual renewal on Helm produces the same two messages.